# Design note: a long-running Ruby process that calls the Claude API

**Context.** A developer leaves a Ruby process running for long sessions. It uses the Anthropic Ruby SDK and relies on a sign-in made with `ant auth login`.

**Transport and types.** The SDK sends HTTP through the standard library's `net/http` and pools connections with the `connection_pool` gem. Comprehensive types and docstrings come with it in YARD, RBS, and RBI.

**Token lifetime.** The access token saved by `ant auth login` is not refreshed by the SDK. Once it expires, calls end in an authentication error, so renewal has to happen outside the SDK. The chosen mechanism is:

```bash
ant auth print-credentials --access-token > /dev/null
```

Renewal takes place if the token is expired or has 2 minutes or less remaining, and the command then saves the replacement. The redirect matters because it keeps the token away from the terminal and logs. The process stays up throughout, since the SDK reads the new token on its next request. A warning that renewal failed calls for a fresh `ant auth login`.

**Failure reporting.** Connection failures and 4xx or 5xx responses raise subclasses of `Anthropic::Errors::APIError`. The process rescues `APIConnectionError` first, which also catches its subclass `APITimeoutError`, and reports `cause`, the underlying exception behind the failed or timed-out connection.

```ruby
anthropic = Anthropic::Client.new

begin
  anthropic.messages.create(
    max_tokens: 1024,
    messages: [{role: "user", content: "Hello, Claude"}],
    model: Anthropic::Model::CLAUDE_OPUS_5_6
  )
rescue Anthropic::Errors::APIConnectionError => e
  warn "Connection problem: #{e.cause.inspect}"
rescue Anthropic::Errors::APIError => e
  warn "API error: #{e.class}"
end
```